After pointing Claude Code's pull request links at the team's internal review site, an engineering manager hears that the change "only half works." The footer badge opens the internal tool, but `#123` in one of Claude's replies is unchanged, and a GitLab project still links to GitLab.

This is how `prUrlTemplate` is meant to behave. Her setting looks like this:

```json
{
  "prUrlTemplate": "https://reviews.example.com/{owner}/{repo}/pull/{number}"
}
```

Claude Code applies the template only to links it renders itself, in the footer badge and in tool-result summaries. Three cases fall outside it. A PR number that Claude writes in a message, such as `#123`, remains exactly as Claude wrote it. GitLab merge request links keep their GitLab URL on both surfaces. Any URL that lacks the `/pull/<number>` shape passes through unchanged.